"Sandboxed orchestration scripts" names a way for a production harness on the Claude API to accept richer plans from the model. The model emits a short orchestration program, which can contain branching, loops and reduce steps, and the harness executes it inside an isolated interpreter. The Python orchestration mode example does not do this: its Workflow tool accepts only a flat list of subtask strings to run as parallel subagents. The scripts are a typical addition for real workloads.